**What was the forced call really for?**

A concert ticketing assistant used `tool_choice: {"type": "tool", "name": "..."}` to make Claude call a particular tool. Its new Claude model doesn't support forced tool use and returns a 400 `invalid_request_error`. The developer switches `tool_choice` to `auto`, then looks at why each call had been forced, since the replacement on the Claude API depends on the goal.

- The seat search had to actually run. She now asks for that tool in a `user` message, and her code checks that Claude calls it.
- The reservation tool broke on malformed arguments. Strict tool use keeps tool inputs valid against their schema.
- A dummy "format summary" tool existed only to get the order summary as JSON. Structured outputs put the response itself in a fixed JSON shape, so she deletes the dummy tool.